`external_key_deleted` is the value of the `type` field in the object that the Claude API's Delete External Key endpoint returns on success. The endpoint, `DELETE /v1/organizations/external_keys/{external_key_id}`, deletes an external key config. Next to `type`, the returned object carries `external_key_id`, a string with the ID of the External Key that was deleted.